An engineer at a help-desk software vendor retrieves a customer's record from the Claude API by ID. The customer says Anthropic approved its request to have its data left unstored, but the response shows no status at all. The engineer's shared HTTP wrapper adds several beta names to every call.

One of those betas may be the cause. The record is a user profile, which represents one end customer, and it carries the status of that customer's application to Anthropic for zero data retention (ZDR). Some betas whose names start with `user-profiles-` leave that status out of the response. When checking approval on Claude Platform, send no beta with that prefix.

After removing it from the wrapper, the engineer retrieves the profile by ID again and looks at `programs.efs.features.data_retention_exemption.status`, where an approved end customer shows `active`.